Older Python code for the Claude API sometimes contains these names:

```
HUMAN_PROMPT
AI_PROMPT
max_tokens_to_sample
completions.create
```

When they appear in code that calls the `anthropic` Python SDK, that code was written for an interface that 0.x offers and 1.x does not. Such call sites must be edited before the project can work on 1.x, while a matching name in code unrelated to the SDK is left alone. The interface that these four identifiers belong to is the Text Completions API.